**`Resource._meta.ui.domain`**

`Resource._meta.ui.domain`, often shortened to `ui.domain`, sets the sandbox origin that an MCP App is served from. An MCP App is interactive UI that an MCP server renders inside a Claude conversation. The field belongs on the content item that the server's `resources/read` handler returns, together with the rest of the resource's `_meta.ui`. Each host that supports MCP Apps defines its own format for the value, and Claude's ends in `.claudemcpcontent.com`.